Invoices at an agency that builds branded chat assistants never quite match the forecast. The culprit is one spreadsheet cell that prices reused prompt text at a tenth of normal input for every client, whichever Claude model the client runs.

Prompt caching reads are charged as a share of the model's base input price, and the share varies:

- 2.5% on Claude Fable 5.2, Claude Mythos 5.2, Claude Fable 5.1 and Claude Mythos 5.1
- 5% on Claude Opus 5.6, Claude Opus 5.5, Claude Sonnet 5.6 and Claude Sonnet 5.5
- 10% as the general rate otherwise

For a client on Claude Opus 5.5, 5% of the $4 input price gives $0.20 per million tokens, while the spreadsheet's 10% would forecast $0.40. The agency fixes the forecast by replacing the single cell with a rate looked up per model.